**Two ways to name the agent when starting a run**

Two colleagues at a beekeeping-supplies shop compare their code for the same inventory assistant. One passes a short string when starting a run, the other passes an object, and they wonder which of them is wrong.

Neither is. In Claude Managed Agents (beta), an agent is a reusable, versioned definition, and a session is a run that refers to it. The TypeScript call `client.beta.sessions.create` accepts the agent as a plain ID or as an object that also names the version. Both go together with `environment_id`.

```typescript
const byId = await client.beta.sessions.create({
  agent: agent.id,
  environment_id: environment.id,
});

const withVersion = await client.beta.sessions.create({
  agent: { type: "agent", id: agent.id, version: agent.version },
  environment_id: environment.id,
});
```

The object form fits when the code should state which version it uses. Either way, the agent must already exist: call `client.beta.agents.create` in setup, not in the request path, and store the ID.